**Q: We keep creating new roles for every slightly different thing our agents need. Is there a way to make access depend on context instead?**

Attribute-based access control (ABAC) does this, as described in Anthropic's "Zero Trust for AI Agents" guide. ABAC evaluates multiple factors before granting access, such as agent identity, resource sensitivity, requested action, time of day, source location and current risk score.

The guide gives two example policies. One allows read access to low-sensitivity data while requiring step-up authentication for sensitive records. The other permits routine queries while blocking bulk exports. According to the guide, ABAC policies adapt to circumstances without requiring new roles for every access pattern.